**Q: I'm building a mod for Claude Code. I need to keep a child process alive for a long time, and I'd also like to know when the user has scrolled up in the transcript. Is there anything for either?**

Claude Code 2.1.336 added an API for each need, both for mods:

- `$.process.open` holds a long-lived child process.
- `view.isScrolledBack` tells when the fullscreen transcript is scrolled away from the bottom.

Use `$.process.open` for the process that has to stay running. For the scrolling question, `view.isScrolledBack` is the one to check, and note that it concerns the fullscreen transcript specifically.